**Q: My Claude Managed Agents session says `idle`, yet posting a `user.message` gets me a 400. I thought idle meant ready for input?**

Look at why it is idle. When a session in Claude Managed Agents (beta) is `idle` with `requires_action`, a tool call is waiting on your client, and a `user.message` returns 400 in that state. Answer the pending calls first and then send your message. This can happen after a `user.interrupt`, when a workflow run's thread still has a call outstanding. The exception is async tools: with those, the `user.message` is usually accepted even while calls are pending.